The cowork-plugin-customizer skill from Anthropic's knowledge-work-plugins repository defines three customization modes. Generic plugin setup applies when the plugin contains `~~`-prefixed placeholders, which mark template values to be replaced. Scoped customization applies when there are no placeholders and the user asked to change a specific part, such as the connectors or one skill. General customization applies when there are no placeholders and the user wants to modify the plugin broadly. The default rule is that a plugin with `~~` placeholders gets generic plugin setup, unless the user explicitly asks to customize a specific part.